Amara curates her company's Claude Code plugin marketplace, which colleagues add by source. She raised a plugin's `version` to `2.0.0` in its marketplace entry, yet colleagues still see `1.0.0` after updating.

Claude Code resolves a plugin's version in a fixed order. For a marketplace added by source, and for every plugin source type except `command`, it uses the first of these that is set:

1. The `version` field in the plugin's manifest
2. The `version` field in the plugin's marketplace entry
3. A value derived from the source type, such as a shortened commit SHA for a `github` source

The plugin's manifest still says `"version": "1.0.0"`, so Amara's entry is never consulted. She can have the manifest string changed, or have `version` removed from the manifest so that the entry's value applies. A `command` source follows its own rule and ignores the entry's `version`.